**Which Compliance API response headers should feed a "quota left" graph, and can I trust them on every endpoint?**

Three headers arrive once your key authenticates:

- `anthropic-ratelimit-requests-limit`: the per-minute request budget.
- `anthropic-ratelimit-requests-remaining`: what is left in the current window.
- `anthropic-ratelimit-requests-reset`: the RFC 3339 timestamp when the window resets and the full budget returns.

The same values let a client ease off as the remaining count falls, before a 429 occurs.

They normally describe the shared budget of 600 requests per minute per parent organization. Two kinds of response can report their own limit instead: those from the Security posture endpoint, and those from the remote (cloud) session list when called with `order_by=updated_at`. Chart those separately so that their numbers aren't mistaken for the shared budget.